**Surely the Claude Fable 5 system card lives under platform.claude.com with the rest of the developer docs? I've tried guessing URLs there and have had no luck.**

That's the wrong domain. The system card is hosted on anthropic.com, at https://www.anthropic.com/claude-fable-5-mythos-5-system-card.

The address names two models because the document is a joint one: it covers safety evaluations and deployment decisions for both Claude Fable 5 and Claude Mythos 5. Claude Mythos 5 shares Claude Fable 5's specifications and pricing, but it is offered separately for defensive cybersecurity workflows and is available only to organizations verified through Anthropic's verification programs, such as the Cyber Verification Program. For either model, use that single anthropic.com link.